An Amazon S3 setup for customer-owned storage in Enterprise Frontier Safeguards (EFS, in beta) rests on three resources that you create in your own cloud account. The first is the S3 bucket, the second is an encryption key that encrypts it, and the third is a set of roles that give Anthropic access. Every time Anthropic assumes one of those roles, your account's logs record it in AWS CloudTrail.